**Q: After I archive a vault with the Claude API, do I just get an empty response, or is there something to parse?**

There is a JSON body. A successful (200) call to the beta Archive a Vault endpoint, `POST /v1/vaults/{vault_id}/archive`, returns a `BetaManagedAgentsVault` object, which describes a vault that stores credentials for agents to use during sessions. The example response looks like this:

```json
{
  "id": "vlt_011CZkZDLs7fYzm1hXNPeRjv",
  "archived_at": null,
  "created_at": "2026-03-15T10:00:00Z",
  "display_name": "Example vault",
  "metadata": {
    "environment": "production"
  },
  "type": "vault",
  "updated_at": "2026-03-15T10:00:00Z"
}
```

Seven fields appear there: the vault's `id`, `archived_at`, `created_at`, `updated_at`, `display_name`, a `metadata` object, and `type`, whose value is `"vault"`.